**Worked example: correcting an internal wiki entry about Claude Code and ZDR**

A developer drafts this entry for a company whose engineers use Claude Code through Claude Enterprise:

> "Claude Code has one ZDR plan. It comes automatically with Claude Enterprise, it covers all data, and the Claude Code ZDR guide applies to API key users as well."

ZDR stands for zero data retention: prompts and responses are not stored at rest after the response is returned, except where needed to comply with law or combat misuse. The draft contains four errors.

*"One ZDR plan."* There are two separate offerings. One is the legacy zero data retention (Legacy ZDR) arrangement for the Claude API, relevant when Claude Code runs on pay-as-you-go API keys from a Commercial organization. The other is ZDR for Claude Code on Claude Enterprise.

*"Comes automatically."* The Enterprise offering covers an organization only when Anthropic has enabled it there.

*"Covers all data."* When metrics logging is enabled in Claude Code, productivity data such as usage statistics is exempted and may be retained.

*"Applies to API key users."* The guide at code.claude.com/docs/en/zero-data-retention addresses Claude Enterprise organizations alone. It explains disabled features and how to request enablement, and it does not describe Legacy ZDR for the Claude API.

The corrected entry reads:

> "We use Claude Code through Claude Enterprise, so the relevant offering is ZDR for Claude Code on Claude Enterprise, which applies once Anthropic enables it for our organization. Productivity data may be retained if metrics logging is enabled. API key usage falls under a separate Legacy ZDR arrangement."